The /call Me plugin, which lets Claude call or text a user's phone, runs three kinds of things: a local MCP server, hooks (actions triggered by events such as a session starting), and background monitors. Its files are stored in the directory `~/.aiphone`. On the network side, the plugin's Claude marketplace listing states that the only host it contacts is callmemcp.com.